The Anthropic account team is the contact for a customer on Claude Models on Google Cloud (Google managed) who wants Zero Data Retention with customer-owned storage. A customer using Claude on Amazon Bedrock goes to a different party, AWS. In both cases the thing being requested is Enterprise Frontier Safeguards (EFS), a beta offering for eligible organizations that use Claude's most capable models.